When one day of Claude Code usage records spans multiple pages, a first query such as `starting_at=2025-09-08&limit=20` returns only part of them. To continue, keep the same date and send back the opaque token found in the response's `next_page` field:

```bash
curl "https://api.anthropic.com/v1/organizations/usage_report/claude_code?\
starting_at=2025-09-08&\
page=page_MjAyNS0wNS0xNFQwMDowMDowMFo=" \
  -H "anthropic-version: 2026-10-21" \
  -H "x-api-key: $ANTHROPIC_ADMIN_KEY"
```

This stable, cursor-based pagination in the Claude Code Analytics API runs through the `page` parameter.